A developer who can read Python and has previously called an HTTP API has the background expected for learning to connect Claude to an API with an MCP (Model Context Protocol) server. Those two abilities are the stated prerequisites of Claude Academy's course on building an MCP server, located at academy.claude.com/courses/build-an-mcp-server.